Martin manages Claude Code for a design agency on the Team plan. He had been asking staff by email not to skip permission prompts in VS Code, and he believed that organization restrictions on remote control reached only Enterprise users.

Claude Code 2.1.69 (March 5, 2026) changed both points. Policy limit fetching, which retrieves limits such as remote control restrictions, was extended to Team plan OAuth users. Before that release it applied just to Enterprise.

In VS Code, the permission mode picker began respecting `permissions.disableBypassPermissionsMode` from the effective Claude Code settings, including managed/policy settings. When that setting has the value `disable`, bypass permissions mode is hidden from the picker. Martin sets `permissions.disableBypassPermissionsMode` to `disable` in managed settings, and his staff no longer see that mode in the VS Code picker.